Between two calls, an event planner asks whether the conference venue has been confirmed. She has little use for an account of which tools were queried or for a pile of unprocessed hits. The summarization rules of the knowledge-synthesis skill, in the enterprise-search plugin of Anthropic's knowledge-work-plugins repository, address the shape of the reply. The skill's stated job is to take raw results from multiple sources and produce a coherent, trustworthy answer, and three of its rules for Claude read:

- "Lead with the answer, not the search process"
- "Do not list raw results — synthesize them into narrative"
- "Group related items from different sources together"

Under these rules the reply opens with the venue's status. It continues as narrative, and a chat message, an email and a document about the same booking appear together even though they came from different tools.